**Where copies of transcripts and cases go**

Anthropic's safety findings about a Workspace's transcripts are called cases, and a single setting covers the destination of copies of both transcripts and cases. It is expressed through nested attributes named `external`, `internal` and `none`; after a recent edit, the new value might not yet be in effect. The `anthropics/anthropic` Terraform provider, given the `efs-2026-10-01` beta value, exposes it on the `anthropic_beta_workspace` data source as `inference_data_privacy.transcripts_storage`.

```hcl
data "anthropic_beta_workspace" "ws" {
  workspace_id = var.workspace_id
  betas        = ["efs-2026-10-01"]
}

locals {
  copies = data.anthropic_beta_workspace.ws.inference_data_privacy.transcripts_storage
}
```